**When a session asks for a commit SHA, my custom checkout script ends up on a detached HEAD. I thought I had to create a branch myself before handing back to the Claude Code runner. Do I?**

You don't. A detached HEAD works, because the runner creates the session's working branch on top of it.

In a Claude Code self-hosted environment (public beta on Team and Enterprise plans), the `checkout` lifecycle hook replaces the built-in clone and fetch, and its obligation is specific: leave a working tree at `CLAUDE_RUNNER_CHECKOUT_PATH`, checked out at the requested revision. That revision arrives in `CLAUDE_RUNNER_REPO_REF`, where an empty value means the repository's default branch. Checking out a tag or SHA directly satisfies the requirement.